**Pre-installing Claude Code plugins for a whole fleet**

Getting plugins onto every machine in an organization involves two jobs: each machine must know the catalog (the marketplace) that holds the plugins, and Claude Code must be told which plugins from it to install and turn on. An administrator handles both at once in Claude Code managed settings. Registering the marketplace is the job of `extraKnownMarketplaces`, and naming the plugins is the job of `enabledPlugins`, so the two keys are set together.